**I thought Claude could only give me text to paste into Office myself. Can it hand me a real file?**

That belief is out of date. With code execution and file creation turned on, Claude directly creates Excel spreadsheets (.xlsx), PowerPoint presentations (.pptx), Word documents (.docx) and PDF files. You describe what you want in plain language, and Claude generates the file in the conversation. From there you have two options: download it, or save it directly to Google Drive. The feature is offered on Free, Pro, Max, Ultra, Team and Enterprise plans across the web, Claude Desktop and Claude Mobile, although Team and Enterprise owners can disable it for their organization.